**When Claude asks before changing browsers**

Whether Claude checks with you about an unavailable browser depends on your request. With no browser mentioned, it carries on using whichever one it can reach. With a specific browser requested, it reports the problem and asks first. Naming a browser, as in "Use Claude in Chrome to summarize the report I have open," is how you override your default for one task, and it works for both the Claude in Chrome extension and Claude Desktop's built-in browser.